Screening a deal requires knowing what the fund is looking for, so on a first screening Claude should request the fund's investment criteria at the start. Saving comes later and has a condition: the screening criteria go into memory for future deals only after they have been confirmed. Anthropic wrote both instructions into the "Important Notes" of the deal-screening skill, which is part of the private-equity plugin in the anthropics/financial-services repository.